# A pairing session about retries in the Anthropic Rust SDK

Priya and Tomas were reading request logs from a service built on the beta Anthropic Rust SDK.

**Tomas:** One call to the Messages API shows up three times. Is that a bug?

**Priya:** It's the default. The SDK sends the request once and retries up to twice more, so three attempts is the ceiling.

**Tomas:** For any failure?

**Priya:** Only certain ones: connection errors, timeouts, 408 Request Timeout, 409 Conflict, 429 Too Many Requests, and 5xx server errors. There is an override, too. When a response includes `x-should-retry` set to `true` or `false`, the SDK obeys that header and not the status.

**Tomas:** The gaps between attempts differ from one request to another.

**Priya:** If the response has a `retry-after` header, the SDK waits as long as it says. Without one, you get a short exponential backoff.

**Tomas:** Then why did this batch submission fail on a 500 with no second attempt?

**Priya:** `client.messages().batches().create()` is one of the create methods with a tighter rule. To avoid making duplicate resources, the SDK repeats those only after a 429 or when it couldn't connect.

**Tomas:** Suppose I want no retries in general, but more for one important call.

**Priya:** `max_retries()` exists on the client builder and on a single request:

```rust
// Default for every request from this client: no retries
let client = ClientBuilder::from_env().max_retries(0).build()?;
// This request alone: up to five retries
let message = client.messages().create(params).max_retries(5).await?;
```